**Bookmarks panel actions and the Learn Claude Code checklist**

Quote and Side question became available for text selected in the Bookmarks panel of Claude Code in VS Code in version 2.1.359, released on January 5, 2027. The Learn Claude Code checklist also reached more setups in that release: VS Code users on Bedrock, Vertex, Foundry and gateways got it.